Halfway through adding Claude to her university department's PingOne environment, Anneke hit form fields asking for an address and an identifier she did not have. Her first instinct was to open a ticket with Anthropic's Support team and wait for someone to send them over.

No ticket is needed, because Support is not where these values come from. When connecting Ping Identity (PingOne or PingFederate) to Claude for single sign-on, the ACS URL, the Entity ID, and the SCIM credentials all appear in the WorkOS setup flow, which lives inside Claude's Identity and access settings. The ACS URL and Entity ID are the service provider details entered in the SAML configuration. The SCIM credentials are used for provisioning, which is available on Enterprise plans and eligible Console organizations only. Anneke starts the SSO setup flow in those settings and copies the values from there.